**jdtls-lsp: Java requirement**

jdtls-lsp, the Claude Code plugin that provides the Eclipse JDT.LS Java language server, requires Java 17 or later. The type of Java installation matters as well as the version: it must be a JDK (Java Development Kit), not just a JRE (Java Runtime Environment). The plugin's README states the requirement as "Java 17 or later (JDK, not just JRE)".